Memory for Claude Managed Agents was announced in Anthropic's changelog on claude.com on April 23, 2026. The entry, titled "Memory is now available on Claude Managed Agents," carried a Beta label and said the feature was available in public beta. It listed the feature as Memory and the account type as API. The feature lets an agent built on Claude Managed Agents keep what it learns in one session and use it in the next one.